**Stopwatch as proof of a cache hit?**

*I've been timing my Claude API calls from Go and treating the quicker ones as prompt cache hits. A reviewer called that guesswork. What should I look at?*

Read the usage object that comes back with the response. The Claude Go SDK exposes two fields there for verifying prompt cache hits: `resp.Usage.CacheCreationInputTokens` and `resp.Usage.CacheReadInputTokens`.

```go
fmt.Println("cache creation:", resp.Usage.CacheCreationInputTokens)
fmt.Println("cache read:", resp.Usage.CacheReadInputTokens)
```

Print both after each request that sets `CacheControl`, then compare the first call with the repeats. Keep the cache lifetime in mind while testing: `anthropic.NewCacheControlEphemeralParam()` uses the default 5-minute TTL.